**I want to track which contracts we've tested. Can Claude in Excel add a status column, or does it only answer questions?**

It builds things too. Claude in Excel adds columns and formatting when you describe them in the sidebar, including status indicators, legends and new calculations. For contract testing, a prompt like this one does the job:

```
Add a check mark column showing testing status for each contract. Use ✓ for tested, IP for in progress, and NP for not yet started. Add a legend at the bottom.
```

The prompt names the column's purpose, defines each of the three markers and says where the legend belongs. Claude then adds the column and the legend to your workbook.